Top-level `await` in a Claude Agent SDK TypeScript script comes with a setup requirement: save the script as an `.mts` file, or set `"type": "module"` in `package.json`. Either one is enough. A `for await` loop over `query()` placed outside any function counts as top-level `await`, as in this script:

```typescript
import { query } from "@anthropic-ai/claude-agent-sdk";

for await (const message of query({
  prompt: "Summarize the files in this directory",
  options: { cwd: "/work/session-a" },
})) {
  console.log(message);
}
```